You may be using message threads with Claude without having chosen to: they are the default in the SDK tool runner. That default matters if the same SDK client is set up to resend refusals to another model. Should a request that continues a thread be refused, the attempt on the fallback model doesn't succeed. The retry mechanism with this restriction is client-side fallback, available in beta as SDK middleware for the Messages API.